# How to list what changed on a Claude Platform workspace

Use the Compliance API activity feed to see edits to a workspace's settings together with user profile attachments.

**1. Request both activity types.**

```http
GET /v1/compliance/activities?activity_types[]=platform_workspace_updated&activity_types[]=platform_workspace_user_profile_attached
```

Continue paging until `has_more` is `false`, since a page shorter than `limit` is not necessarily the last.

**2. Keep the workspace you care about.** Both types have a non-optional `workspace_id`. This Python function takes one parsed response page:

```python
def workspace_changes(page, workspace_id):
    for a in page.get("data", []):
        if a.get("workspace_id") != workspace_id:
            continue
        if a.get("type") == "platform_workspace_user_profile_attached":
            yield ("profile attached", a["user_profile_id"])
        elif a.get("type") == "platform_workspace_updated":
            for u in a.get("updates", []):
                yield (u["type"], u["previous_value"], u["current_value"])
```

**3. Interpret the setting edits.** `platform_workspace_updated` means that the workspace was updated. Each entry in its optional `updates` array pairs the value just before the change with the value just after, both as strings. The entry's `type` tells you which field moved: `name` or `display_color`; `allowed_inference_geos` or `default_inference_geo`; `inference_data_retention` or `external_key_config_id`; `tag_count`; one of the limits `max_api_keys`, `max_api_key_age_hours`, `max_members` and `max_oauth_apps`; or `unspecified`.

**4. Interpret the attachments.** `platform_workspace_user_profile_attached` means that a user profile was attached to the workspace, so inference requests the workspace serves must name that profile. `user_profile_id` is the profile's tagged ID. None of the `updates` types names a user profile, so the request in step 1 asks for this activity type explicitly.